A six-person startup requires two sign-offs on everything, and small safe changes sit waiting for a second reader. The CTO wants to keep two as the norm and accept one for low-risk work.

Claude Approvals, in public beta on Team and Enterprise plans, can express that with a classifier, which answers a question about the change. With a custom classifier saved in `.claude/classifiers/change_risk/` that can answer `low`, she writes this policy file:

```yaml
# .claude/approvals.yml
version: 1
rules:
  - purpose: "Two people. One is enough when the risk is low."
    paths: ["**"]
    verdict: { claude: comments, seats: 2 }
    override:
      - { if: "repo/change_risk = low", verdict: { claude: comments, seats: 1 } }
```

The rule's verdict, `seats: 2`, requires two people. The override lowers that to one when `repo/change_risk` answers `low`. The stricter number stays on the rule because the rule's verdict applies when a run gives no answer.